`OutputConfig.Effort` determines how deeply Claude Opus 5.6, Claude Sonnet 5.6 and Claude Opus 5.5 think when they are called through the Anthropic C# SDK. Thinking is always on for these three models, so effort is the control for its depth. Left unset, it is `medium` on all three. Claude Opus 5 has a different default, which is `high`.